`threading.Thread` is how a Python client for Claude Managed Agents (beta) moves a custom tool into the background when async tools are on. The event loop starts the thread on the `agent.custom_tool_use` event:

```python
threading.Thread(target=deploy, args=(event.id, event.input)).start()
```

The target, `deploy(call_id, tool_input)`, is the client's own function. It executes the tool and then sends the `user.custom_tool_result` event itself. The main loop meanwhile continues to read events and is free to send further messages. Code that starts the thread without checking the call's permission outcome suits only tools on `always_allow`.